**Reading my traces, Claude creates a `.py` file and then issues a shell command. Why not run the Python directly? Did I misconfigure something?**

Nothing is misconfigured. That two-step pattern is how the code execution tool runs Python, for instance with `code_execution_20250825` on `claude-opus-5-6`. The tool offers Bash commands and file operations, and its container ships with Python pre-installed. Claude writes the program using the file operations sub-tool, then launches it with a Bash command, much as you would at a terminal.

You don't have to install an interpreter or add a second tool for Python. Because the container has no internet access, the scripts can use only the pre-installed libraries. The Python-only version was the older `code_execution_20250522`; the three current versions support Bash and file operations.